**Using a pre-registered OAuth client with the MCP Inspector**

A pre-registered OAuth client needs the Inspector's redirect address, and the MCP Inspector web client displays it as a read-only **Redirect URI**, derived from the callback path and the origin where the Inspector was opened. Alongside it you enter the client ID, the secret and a space-separated list of **Scopes**. Token behavior is adjusted with **Request refresh token**, **Send scope on token refresh**, **Use DPoP (sender-constrained tokens)** and **Revoke tokens on clear**. Extra authorization parameters and replacement authorization or token URLs can be supplied too. All of this lives in the server's **OAuth Settings**.